Looking for `(current)` in the tab summary below a click result will turn up nothing. In the Claude API's browser use tool (`browser_toolset_20260801`), those lines show only an ID, a quoted title and a URL, as in `• tab_id tab-2: "Pricing" (https://example.com/pricing)` under `- Available tabs:`. A separate line, `- Executed on tab_id:`, names where the call ran: the `tab_id` input when given, else the active tab. With no such input and an empty `tabs` list in the `browser_state` block, no tab can be named and the summary is omitted. This summary is the `Tab Context` footer.